**Q: We have two computer use agents, one on `computer_20251124` and one on `computer_20250124`. Do they each have their own successor, and can I handle the upgrade with a find-and-replace?**

They share one successor, but find-and-replace won't finish the job. On a Claude model that supports the computer use toolset, `computer_toolset_20260801` takes the place of both `computer_20251124` and `computer_20250124`. Changing the tool type comes first. After that, work through the remaining changes in Anthropic's migration guide for moving from `computer_20251124`, because the new type string is only part of what the migration requires. Confirm too that the model behind each agent supports the toolset: the Claude API answers any Anthropic-defined tool type that a model doesn't support with a 400 `invalid_request_error`.